A wholesale coffee roaster's order agent is still presenting last quarter's secret to the shipping service. The developer is sure she fixed this: she put the new secret into the variable behind `secret_value_wo` and ran Terraform, yet the new value never arrived.

This is how the Anthropic Terraform provider, currently in beta, treats `secret_value_wo` on an `anthropic_beta_vault_credential`. The argument is write-only: its value travels to the API and is stored in neither state nor plans. Terraform can't detect that a write-only value has changed, and the API never returns secrets, so an edit to the value alone passes unnoticed.

Each write-only argument has a companion `_wo_version` argument, in the way that `token_wo` has `token_wo_version`. She needs to change the companion of `secret_value_wo` too. The next apply then sends the new secret.